**Q: A customer rolled out our connector to their entire Claude Team organization and says no sign-up option popped up. Will their staff miss it too?**

Not necessarily. Whoever adds a connector for a whole Team organization doesn't see the dialog box with **Continue with Claude**, so your customer's experience is expected. Members of that organization see it when they first connect.

One setup changes that: if an admin manages how members sign in to your connector, Claude displays no dialog box. Ask the customer whether that applies before telling them what their staff will see. All of this assumes Anthropic has already turned on the dialog box for your listing, as part of the beta for signing in with Claude.